**Meeting Calendar use case (`meeting_calendar`) in the email agent demo**

Meeting Calendar is an example use case in the undated UI state proposal for the Claude Agent SDK email agent demo. Its state is defined in the TypeScript file `meeting-calendar.ts`. Three components display it: `calendar-week-view.tsx`, `upcoming-events-list.tsx` and `event-timeline.tsx`. The actions are `accept-meeting.ts`, `decline-meeting.ts` and `propose-new-time.ts`, and the listener `calendar-invite-listener.ts` parses calendar invites.

```typescript
export const config: UIStateTemplate<MeetingCalendarState> = {
  id: "meeting_calendar",
  name: "Meeting Calendar",
  description: "Tracks events and meetings",
  initialState: { events: [] }
};
```